**Upgrade rejected, but only for one of our agents**

*We moved six Claude Managed Agents agents to a new model with identical requests. Five worked, and one returned 400. The odd one out consults a second model for advice. Related?*

Probably. That second model is the agent's advisor, and in Claude Managed Agents (beta) the agent's model and its advisor must form a valid pair after an update. If the current advisor doesn't pair with the new model, the API returns a 400 error.

Choose an advisor model that pairs with the new one and change both in a single update. The advisor setting lives in the `multiagent` block, and how much of that block you send depends on its type. If your code reads the advice, check first, because some advisor models show your client only a placeholder.